**`client.models()` in the Anthropic Rust SDK**

`client.models()` carries two methods in the Anthropic Rust SDK. `retrieve` takes `ModelRetrieveParams`, calls `GET /v1/models/{model_id}`, and returns a single `ModelInfo`. `list` takes `ModelListParams`, calls `GET /v1/models`, and returns `Page<ModelInfo>`, a page of those same records. Both types are what the call yields after it is awaited.

```rust
client.models().retrieve(p).await // p: ModelRetrieveParams -> ModelInfo
client.models().list(p).await     // p: ModelListParams -> Page<ModelInfo>
```